Priya, a mobile developer at a tutoring startup, is building live video lessons in React Native with the Zoom Video SDK. She has noticed that several screens each keep their own idea of who is muted, and those ideas drift apart. She wants one agreed way to react to whatever happens during a call.

The Event Handling Pattern example speaks to this. It ships in the partner-built Zoom plugin, a Claude plugin for planning, building and debugging Zoom integrations that lives in Anthropic's knowledge-work-plugins GitHub repository. Its recommendation has two parts: attach the event listener or listeners early, and route all event types through a centralized state handler, meaning a single place that receives events and updates the app's state. For Priya, that means session, media, chat and recording events all flow into one handler instead of being handled screen by screen.